**Can other services on my network call the MCP tunnel proxy?**

I've been assuming that the proxy in our Claude Enterprise MCP tunnel stack accepts only requests coming from Anthropic.

**Answer:** That assumption is wrong. The proxy, which decrypts tunnel requests and forwards them to your MCP servers, doesn't authenticate its caller. Any process able to reach the proxy can therefore reach the MCP servers behind it, and that includes callers inside your own network.

Anthropic does restrict tunnel access, which stops callers on the internet. The tunnel's TLS session, however, doesn't prevent the threat from internal callers. Put the check on the servers: require OAuth on each MCP server so that it authenticates whoever calls it, regardless of how the request got there.